A warehouse inventory vendor has built and tested a connector, and it wants new customers to open an account as they add it in Claude. Its developer tries to send the connector to Anthropic through the Claude Console and can't. He holds the roles he needs, so he looks at the organization itself, which already uses a customer-managed encryption key.

That setting explains the block. Sign-up from your connector, the beta feature behind the **Continue with Claude** dialog box, doesn't accept connector submissions in the Console from an organization with certain data settings. Zero data retention, HIPAA readiness, and a customer-managed encryption key are examples of such settings, and any one of them is enough.

The restriction comes from the Console organization's configuration, so changing the connector's code won't lift it. The developer's route is to contact Anthropic support in place of submitting through the Console.